"Commercial rates — internal, check these before you say yes" is the heading of a section in the approval draft produced by the Claude for Manufacturing `onboarding` skill. It lists each rate's value, and it is the only place in the conversation where those values are restated. The question asking for the yes, the confirmation after the write and everything else name the rates without their values. A confirmation, for example, reads "labor rate is confirmed in the plant profile".